A platform engineer is asked where a back-office assistant's limits on changes are defined, how to try approvals in a terminal, and where the scheduled digest lives. The merchant agent in the `anthropics/commerce-agents` repository puts these in different places.

The change guardrails are in `merchant-agent-core` (import `merchant_agent`), together with the types, `MerchantBackend`, prompt, tool contracts, gates and executor. `merchant-agent-runtime` (import `merchant_agent_runtime`) holds `MerchantAgent` and the analysis delegate on the Messages API. `merchant-agent-sdk` (import `merchant_agent_sdk`) is the Agent SDK version, and its approving console lets him accept or reject staged changes with y/N:

```bash
python merchant-agent/runtime-agent-sdk/main.py
```

The scheduled digest is in `merchant-agent/managed-agents/`, next to the manifest and merchant MCP server for Managed Agents.